Owen, a QA engineer, works in a folder where a script fetched a single revision and checked it out directly, leaving no branch at all. When his cloud review is refused, he considers deleting the folder and downloading everything again.

One git command is enough. The error he sees, `Your checkout has no branches (detached HEAD only)`, comes from ultrareview in Claude Code, the review run with `/code-review ultra` or `claude ultrareview`. Claude Code uploads the repository as a git bundle, and a repository with no branches or other refs can't be bundled. The fix is to create a branch at the current commit:

```bash
git checkout -b <name>
```

Owen replaces `<name>` with a branch name of his choice, for example `git checkout -b review-me`, and then reruns the review:

```text
/code-review ultra
```